**What 110,473 tokens bought in an expense analysis**

Finding three over-budget engineers cost 110,473 tokens, 4 API calls and 35.38 seconds in one recorded run on the Claude API. The task was to check the Q3 travel spending of an engineering team against a standard $5,000 limit, using a mock expense API and the model `claude-sonnet-4-6`. All three people over the limit were found. That run was the traditional tool calling baseline of the Claude Cookbook's Programmatic Tool Calling (PTC) tutorial of November 24, 2025, which measured it before switching to tools called from code in the code execution environment.